An analytics lead is deciding whether a recorded session on AI-assisted data work would match her team's problems. She wants to know which kinds of emergencies it has in mind.

Anthropic's webinar "Claude Code for Data Engineering" calls these emergencies "fire drills" and names three. In the first, a pipeline breaks, but no one knows why or what is impacted downstream. In the second, a user reports data staleness, and it takes hours to track down the upstream failure. In the third, a KPI (key performance indicator) value changes, and the reason is buried under 3 simultaneous PRs, or pull requests. In each case the cause is hard to find. The on-demand session then covers how Anthropic's data engineering team hands much of this reactive work to Claude.